**Q: I was browsing Anthropic's Small Business plugin on GitHub and found a file called `shared/chain-seams.md`. What is it for?**

It documents a class of defect that appears only when a command runs end to end, passing work from one skill to the next. The file sits in the Small Business plugin in the anthropics/knowledge-work-plugins repository, and it says none of the defects it lists exist inside any single skill. Its argument is stated directly: "A chain is not its steps. It is the joins between them, and the joins are where the wrong answers live." A seam, in this sense, is the handoff between two steps of a chain, where a value or a promise that was sound in one skill becomes wrong in the next.